**Two keys in our deploy config look redundant**

*Tidying config for a webhook-triggered Claude Managed Agents self-hosted worker in Python. It has `ANTHROPIC_WEBHOOK_SIGNING_KEY` and `ANTHROPIC_ENVIRONMENT_KEY`. Surely one is legacy and can go?*

Keep both, because they do separate jobs. The webhook signing key, a value that starts with `whsec_`, is what the handler uses to verify the payloads that arrive at your endpoint. The environment key authenticates the worker itself, and the Python client takes it as `auth_token`:

```python
import os
import anthropic

environment_key = os.environ["ANTHROPIC_ENVIRONMENT_KEY"]
client = anthropic.AsyncAnthropic(auth_token=environment_key)
```

The signing key is exported on the handler host:

```bash
export ANTHROPIC_WEBHOOK_SIGNING_KEY="whsec_..."
```

One checks incoming deliveries, and the other identifies your worker. Prebuilt self-hosted workers are in beta on the Claude API and Claude Platform on AWS.